A graduate student in agricultural economics has one specific question about crop subsidies in another country. A list of links is not enough for him: he wants an answer drawn from current web pages, with references he can check.

Within the Oxylabs Web API plugin for Claude, the component built for this is `oxylabs-web-research`. It answers a question from live web sources and supplies citations. It works in two steps, using the Oxylabs Web API first to search and then to read the pages. Results are ranked for the target country, which suits a question about one nation's policy, and full pages are read as clean Markdown, a plain-text format with simple markup. The citations let the student trace the answer to its sources. `oxylabs-web-research` is included in the plugin, which Oxylabs makes and which is listed in the Claude marketplace.